**Zoom GraphQL Compared with REST and with Webhooks**

The Zoom plugin for Claude, a partner-built plugin in the anthropics/knowledge-work-plugins repository on GitHub, includes guidance on Zoom GraphQL. That guidance draws boundaries between GraphQL and two neighbouring mechanisms, the REST API and webhooks.

*Coverage: GraphQL against REST.* The plugin describes GraphQL as an alternative query surface, a second route for requesting data from Zoom. The two routes do not cover the same ground. In the guidance's words, "Not all REST resources are available."

*Pagination: GraphQL against REST.* Pagination is the practice of returning a long result in parts, with a marker that lets the client ask for the next part. Zoom GraphQL uses "cursor" pagination, while Zoom REST uses `next_page_token`. The plugin lists confusing the two as a pitfall seen in forum threads.

*Purpose: GraphQL against webhooks.* A webhook is a notification that a service sends to an app when an event happens, whereas a query is a request that the app itself makes. The second pitfall the plugin records from forum threads is the assumption that GraphQL replaces webhooks, and its answer is three words long: "It does not."

| Question | What the Zoom plugin's guidance says |
|---|---|
| What is GraphQL's role? | It is an alternative query surface. |
| Does it expose every REST resource? | No, not all are available. |
| Is its paging the same as REST paging? | No, "cursor" pagination should not be confused with `next_page_token`. |
| Can it stand in for webhooks? | No, it does not replace them. |